`speed: "fast"` is the setting that opts a Messages API request into fast mode. On Claude Fable 5.2, a request carrying it can run in fast mode and is then charged fast mode prices, so delete `speed` if that isn't wanted. Requests without it need no change. Claude Opus 4.8 has no fast mode and returns an error for this setting, which means `speed` must stay out of anything still sent to `claude-opus-4-8`, retries included.